After a dispatcher at a taxi cooperative edits one setting of a running agent session, the side panel goes almost blank. The code overwrites its stored session object with whatever the change notification contains.

In Claude Managed Agents, `session.updated` is emitted when a session update changes at least one field, and it carries only the changed fields. It is a partial record and not the whole session, so it must be merged into the stored copy. In Python, with the event parsed from JSON into a dict:

```python
def apply_update(stored, event):
    for key, value in event.items():
        if key not in ("id", "type", "processed_at"):
            stored[key] = value
```

The function skips `id`, `type` and `processed_at`, which every persisted event carries. A field that is absent did not change. A `null` value is real information: removing a budget arrives as `budget: null`.